A developer maintains an internal Go tool that registers Claude plugins through the beta methods and prints a friendly message when a name is already taken or a scan is still running. After a dependency update, the build cannot find several error types whose names start with Beta.

Those types moved in version 2.22.0 of the Anthropic Go SDK, released on 2026-12-14, when plugins gained support outside beta. For beta callers, the error and details types for `plugin_name_taken`, `registration_pending`, `scan_failed`, `scan_pending`, `skill_name_taken` and `unsupported_charset` lost their Beta prefix and moved out of the beta namespace. She updates her references to the unprefixed types.

One more removal may affect her tool. A plugin installation setting's target lost its `organization_member` variant, so code that builds or handles that variant has to go.